# Decision Guide: May the Modernization Move Forward?

`modernize-status <system>`, a command in the Code Modernization plugin from Anthropic's claude-plugins-official repository, shows progress, stale work and the exact next command on one screen, and is meant as the starting point when you are unsure. These are situations its report can reveal.

**Flagged rules are still open.** `RULE_REVIEWS.json` counts the rules a person has marked confirmed, wrong or needs discussion, and those still waiting. Review comes before the brief.

**The brief is unsigned.** `MODERNIZATION_BRIEF.md` has an approval block, and the brief needs approval before its Phase 1 command.

**The brief is out of date.** Rerun `brief` if it is older than `ASSESSMENT.md`, `topology.json` or `BUSINESS_RULES.md`, or if an uplift's brief is older than `DELTA_CATALOG.md` or has no catalog. Two related flags exist: `TOPOLOGY.html` older than `topology.json` calls for the render step of `map`, and `TRANSFORMATION_NOTES.md` older than `BUSINESS_RULES.md` means that module may miss the latest rules.

**An uplift has no `PLAYBOOK.md`.** The pilot has not happened, so do not fan out. Uplift's other files are `DELTA_CATALOG.md`, `BASELINE.md` and `modernized/$system-uplifted/UPLIFT_NOTES.md`, which says per unit whether it builds on target and whether the baseline was reproduced.

**A module is built but unverified.** Run `verify` before building another. Claude is told not to describe a built module as done until `verify` reports PROVEN and a person has signed it.

**What was built is verified.** Harden follows, with `SECURITY_FINDINGS.md` and `security_remediation.patch` as its artifacts.